**Trust and resume** is the button you select in Claude Desktop to continue a conversation imported from Claude for Government Web, the web app. It appears in the **Resume imported session?** prompt, which Claude Desktop shows the first time you send a message in an imported conversation. The confirmation is asked separately for each imported conversation.